At a solar installation company, a developer changed one permission on the quote-drafting agent and sent only that entry. New conversations lost the pricing lookup, while a conversation opened yesterday still behaved the old way.

Both symptoms follow from how updates work in Claude Managed Agents (beta). An agent update replaces the whole `tools` array (`Tools` in C# and Go), so any entry left out is gone. He has to send every entry he wants to keep, including the custom pricing tool.

The second symptom comes from scope: an agent update reaches only new sessions. To tighten yesterday's session, he updates that session's tools directly. The session must be `idle` for that update, and the replacement rule holds there too, so the request again carries the complete array and not only the changed entry.